**LLM-proposed improvements to `SKILL.md`**

Asking an LLM to propose changes is the most effective way to turn Agent Skill eval results into improvements. Give it the current `SKILL.md`, the file with the skill's instructions, together with all three eval signals: failed assertions (checks the output did not meet), human feedback from reviewing the outputs, and execution transcripts (full logs of each run). The LLM can synthesize patterns across failures, reviewer complaints and transcript behavior that would be tedious to connect manually.